Claude Mythos 5 is the single gap when the Amazon Bedrock (bedrock-runtime) model list for mid-conversation system messages is laid beside the list shared by Claude Models on Google Cloud (Google managed) and Microsoft Foundry (hosted on Anthropic). A mid-conversation system message is a `role` `"system"` entry appended to `messages` in the Messages API. The two latter platforms name thirteen models. Bedrock-runtime names the same ones except Claude Mythos 5, and it offers the feature through InvokeModel only.